**Why can't I find my batch and Claude Code requests on the Console Logs page?** *I wanted to confirm that they carried our customer's user profile ID.*

They aren't listed there. For the Claude API, the Logs page in the Claude Console covers Messages API requests from the last 30 days. Batch, Claude Code, Claude Agent SDK and Claude Managed Agents requests are excluded.

For a Messages API request inside that window, the spot check is simple: open the request, and if it carried a user profile ID (the `uprof_` value that identifies your end customer), the page shows it as **User profile**. For traffic the page doesn't list, you need another check, such as asking your account team what share of your end-customer requests carry an ID.